**Workshop Plan: A First Session with the Anthropic Terraform Provider**

**Goal.** Each participant installs the Anthropic Terraform provider (beta), signs in, applies a configuration and confirms that it is stable.

**Send ahead of time.** Participants install Terraform 1.11 or newer and the `ant` CLI. Anyone who plans to add Claude Managed Agents resources, such as an agent or an environment, also needs an organization with access to Claude Managed Agents; that access matters only for those resources.

**Part 1: Write the file.** Everyone creates an empty directory and saves this as `main.tf`, then adds the resources they want to create beneath it:

```hcl
terraform {
  required_providers {
    anthropic = {
      source = "anthropics/anthropic"
    }
  }
}

variable "organization_id" {
  type = string
}

provider "anthropic" {
  organization_id = var.organization_id
}
```

**Part 2: Run the commands.** Participants replace the zeros with their own organization ID.

```bash
ant auth login
export TF_VAR_organization_id="00000000-0000-0000-0000-000000000000"

terraform init
terraform plan
terraform apply
```

Pause after the first line to explain that the login now lives in a profile, a named configuration file, and that the provider reads it from there. Pause again after `terraform init`, which is the step that pulls the provider from the Terraform Registry.

**Part 3: Check the result.** Have the room run `terraform plan` a second time. The expected output is `No changes`. If a participant sees proposed changes that they never wrote, help them file the case as a bug on GitHub at `anthropics/terraform-provider-anthropic`.